`swe.md` is a file in the project-artifact skill, which lives under `plugins/project-artifact` in the anthropics/claude-plugins-official repository. It covers software projects whose workstreams are pull requests (PRs). All of the skill's `SKILL.md` instructions still apply to these projects, and the X.Y numbering convention is the only real departure from the base template. The rest of `swe.md` explains how to pull PR state, supplies a per-PR write-up fragment, and lists an optional menu of additions for a heavyweight project.